Async tools in Claude Managed Agents (beta, header `managed-agents-2026-04-01`) stay with a session that already has them. If Anthropic stops offering async tools for new sessions, existing sessions keep them. The change shows up at session creation instead: a request for a new session with async tools gets status 400, error code `async_tools_unsupported`, and a message that contains `is not available for this session`.